A solo app developer who already works inside Claude Code all day wants to add image and video generation without leaving it. QuickDesign offers a Claude Code plugin, installed from inside Claude Code with two slash commands:

```text
/plugin marketplace add ottasilver/quickdesign-cli
/plugin install quickdesign@quickdesign
```

Those two lines are not the whole setup. The plugin delivers QuickDesign's skill, but it does not bundle the `quickdesign` binary; the README explains that the plugin keeps distribution lean by leaving node binaries out. Actual generation needs the binary on PATH, so she still installs the QuickDesign CLI from npm in a regular terminal:

```bash
npm install -g @quickdesign/cli
```

If she skipped that step, she would have the skill but no program to produce the images and videos. Node.js 18.17 or later is required.